The summary that the portfolio-monitoring skill in Anthropic's anthropics/financial-services repository asks Claude to produce has five parts. It opens with a one-paragraph executive summary saying whether the portfolio company is tracking ahead of, behind or on plan. A table of key performance indicators follows, showing actual vs. budget vs. prior period. The last three parts are red and yellow flags with context, covenant compliance status (if applicable) and questions for management.